User text in a local session, one run on a user's machine, may include material from a skill. When the client sends skill content as message content, Anthropic's Compliance API returns it without separating it from other user text. Remote sessions in the cloud include skill content as well. For an artifact that Claude generated, the place to look is the tool-call inputs, and for file names or text file contents it is tool-call inputs and outputs. All of this is found in the session transcript.